After his sales team started using add-ons in Cowork, Kwame wants to tell apart people who lean heavily on one from people who try several. List User Activity (`GET /v1/organizations/analytics/users`) gives him both views. It serves organizations on a Claude Enterprise plan and requires an API key with the `read:analytics` scope.

Within each row, `cowork_metrics.plugins_used_count` is the total number of plugin invocations in Cowork sessions, while `cowork_metrics.distinct_plugins_used_count` is how many different plugins were used. Both are null while Cowork plugin-use metrics are not enabled for the organization. The distinct figure has two further conditions: over a date range (`starting_date` to `ending_date`) it is approximate, with typical error under 2%, and it is null on aggregated rows where a distinct count cannot be computed.